The receive-webhooks skill in the Ngrok Agent Skills plugin for Claude receives and verifies inbound webhooks. Its Claude marketplace listing gives Stripe, GitHub, Twilio, Slack and Shopify as examples of the providers that send them. The skill delivers the webhooks to a local or private service without exposing that service to the public internet.